**Adding another tool to a hand-written Claude loop**

Growing from one tool to many leaves the manual loop around the Claude API unchanged. Claude must learn that the new function exists, so its JSON schema definition joins the request's `tools` array. The developer's code must also know what to execute when that function is requested, so the switch statement gains a branch. In TypeScript, a forecast tool backed by the application's `getForecast` function adds:

```typescript
case "get_forecast":
  return getForecast(input.city);
```

Routing each request to the right function by reading `block.name` from the `tool_use` block is called dispatching on the tool name.